About an hour is the lead time to allow before relying on a new workspace rate limit. If a team raises a Claude workspace's override from 1,000 to 2,000 requests per minute ahead of a heavier workload, traffic stays limited to 1,000 until the change is in effect. Lowered and cleared overrides follow the same timing, with the earlier values enforced in between. This window applies to changes made through the Rate Limits API's `POST /v1/organizations/workspaces/{workspace_id}/rate_limits/{rate_limit_id}` endpoint in the Admin API.